**Say I get my slide check and want to reword question 2. Is it true the skill leaves everything else alone? And how are the results handed to me in the first place?**

That's right. For revisions to a slide-based check, Anthropic's k12-check-for-understanding skill tells Claude to change the affected slide and its place in the teacher guide, and nothing else. Rewording question 2 would therefore touch that one slide and the matching part of the guide, where each item appears word for word as on its slide. For the handover, the skill instructs Claude to give the teacher the links in plain words and not to talk about tools or formats.